MoSPI is a listing in the Claude marketplace that carries the description "India's official statistics via natural language." It gives access to the official statistics of India's government through natural-language requests, and the listing offers an "Add to Claude" option. The name is the abbreviation of the Ministry of Statistics and Programme Implementation, Government of India.